**A client is promised "never a cent over $800"**

A freelancer building a greeting-card verse generator wants to guarantee the client a hard monthly maximum, and plans to enter $800 in the Claude Console and call it done.

On Claude Models on Google Cloud (Anthropic managed), the Claude API run by Anthropic through a Google Cloud project, a spend limit that the organization sets at `platform.claude.com/spending/spend-limits` makes requests return the spend limit error when it's reached. The app should handle that error. Two details affect the promise:

* **List prices:** Spend is counted before discounts, so a client with a discount reaches the limit while its actual charges are lower.
* **Delay:** Recent usage can take a few hours to count. Requests can keep succeeding for a while after the limit is passed, and the client pays for them.

The setting can't guarantee an exact maximum, so the freelancer should leave a margin below $800.